"Anything without a `delivery` object was typed by a human" is the rule inside a music label's script that ranks its most active Claude Tag users. One manager tops the list, yet her entries look like automated release reminders.

That rule does not hold for remote session transcripts from the Compliance API, which Claude Enterprise organizations use to read cloud sessions. The `delivery` object describes how a message from another bot or Claude session arrived, but its absence proves nothing about authorship. An app that posts through a person's Slack account can produce `user` messages. Claude's answers from that person's own session can show up with the `user` role as well. The script should read `role: "user"` as a message on the user side of the transcript, and it should stop presenting the count as human typing.